**Q: I got the final message from Claude's tool runner and printed it, but it's a whole object. How do I show only the words of the answer?**

The message's content is a list of content blocks, so loop over it and print the text blocks. With the beta tool runner in Python:

```python
final_message = runner.until_done()
for block in final_message.content:
    if block.type == "text":
        print(block.text)
```

TypeScript makes the same check with `block.type === "text"`, and PHP with `$block->type === 'text'`. C# uses a method that hands you the text block when there is one:

```csharp
foreach (var block in finalMessage.Content)
{
    if (block.TryPickText(out var textBlock))
    {
        Console.WriteLine(textBlock.Text);
    }
}
```

In each case `runner` is the tool runner you created, and the final message is the last one Claude sent.